**How to page through every memory store with curl**

This procedure reads the full list of memory stores from the Claude API's beta List Memory Stores endpoint, `GET /v1/memory_stores`, which returns results one page at a time.

1. Request the first page by leaving out the `page` query parameter:

```bash
curl https://api.anthropic.com/v1/memory_stores \
    -H 'anthropic-version: 2026-10-21' \
    -H 'anthropic-beta: agent-memory-2026-07-22' \
    -H "Authorization: Bearer $ANTHROPIC_API_KEY"
```

2. Read the `data` array. It holds `BetaManagedAgentsMemoryStore` objects with the newest store first, and it is empty if no store matches. Since this request sets no `limit`, at most 20 stores come back.

3. Look at `next_page`, the token that points to the following page. A string such as `page_MjAyNS0wNS0xNFQwMDowMDowMFo=` is what to send next, while `null` means there are no more results.

4. Pass the token back as `page`. Here the shell variable `NEXT_PAGE` holds it:

```bash
curl -G https://api.anthropic.com/v1/memory_stores \
    --data-urlencode "page=$NEXT_PAGE" \
    -H 'anthropic-version: 2026-10-21' \
    -H 'anthropic-beta: agent-memory-2026-07-22' \
    -H "Authorization: Bearer $ANTHROPIC_API_KEY"
```

5. Repeat steps 2 to 4 until `next_page` is `null`.

To make fewer requests, raise the page size. The `limit` query parameter is the maximum number of stores per page, and its value must be between 1 and 100. A list of 250 stores takes three requests with `limit=100`, compared with thirteen at the default of 20.